**A colleague mentioned Rogo's "Felix." My understanding is that it coordinates AI work on long finance tasks and uses Claude alongside other models. Have I got that right?**

Yes. Felix is Rogo's agent orchestrator for end-to-end financial workflows, as Head of Product Strib Walker described it in a Q&A with Anthropic. It takes on multi-step assignments of the kind that define finance work: building decks, financial models, and documents from start to finish, "with the structure, formatting, and rigor the work demands." Anthropic models are available through Felix, but not exclusively so. Walker said Claude is one of several frontier models Rogo draws on inside it.